**Q: I'm new to ads and my dashboard shows spend, impressions, CTR and cost per click. What do they tell me, and where can they fool me?**

A: The diagnostics reference of the ad-manager skill in Anthropic's Small Business plugin gives each one a use and a trap. Spend is what a campaign cost, but it tells you nothing on its own. Impressions count how many times the ad showed, and they reward cheap, worthless audiences. CTR (click-through rate) shows whether the creative earns attention, yet a great CTR leading to a bad landing page still produces nothing. Cost per click measures the cost of attention and says nothing about quality. The reference reserves the title of "the working number" for cost per result.